**How long do artifacts stick around in a ZDR organization? I'm thinking of Claude Docs and Claude Sheets in particular.**

They are kept until deleted, unless your organization sets a retention period for them. Zero Data Retention (ZDR) for Claude Code on Claude for Enterprise does not cover artifacts in chat conversations or Cowork sessions, and Claude Docs and Claude Sheets count as artifacts here. If you want them to expire, your organization has to set that retention period.

Inside Claude Code the situation is different: with ZDR, artifacts are not available at all, because they require storing their content on Anthropic-operated infrastructure.